**Two cases in MRTR error handling**

Error handling in the Multi Round-Trip Requests (MRTR) pattern of the Model Context Protocol (MCP), specification version 2026-07-28, separates two kinds of problem. The first is a protocol error, meaning malformed JSON, an invalid schema, or an internal server error, and the server SHOULD answer it with a JSON-RPC error response. The second is requested input that the client left out of its retry and that the server needs. For that, the server SHOULD send another `InputRequiredResult`, the response that asks the client for input.